Back from two weeks of leave, an engineering lead faces a Linear inbox with hundreds of entries. He wants most of them cleared, one postponed until next week, and a few removed from view. Linear's GraphQL API has a separate mutation for each job, as listed in the `linear-api` skill reference of Anthropic's claude-tag-plugins repository. `notificationMarkReadAll(input)` marks all notifications read in one call. `notificationUpdate(id, input: {readAt, snoozedUntilAt})` works on a single notification, either marking it read through `readAt` or snoozing it through `snoozedUntilAt`. `notificationArchive(id)` archives a notification. He would snooze the entry he wants to revisit, archive the few he is finished with, and mark the rest read. The same reference says to always check `success` in a mutation's result.